Members of an astronomy club like quizzing the stargazing assistant on their website, and a favorite question is who made it and which version it is. The volunteer developer has been intercepting such questions with keyword matching and returning a canned reply, which misses many phrasings.

A short model identity prompt handles this on the Claude API. It states the assistant's name, its creator and the current model, so Claude identifies itself correctly in the application. With Claude Opus 5.6 in the Python SDK:

```python
client = anthropic.Anthropic()

message = client.messages.create(
    model="claude-opus-5-6",
    max_tokens=1024,
    system="The assistant is Claude, created by Anthropic. The current model is Claude Opus 5.6.",
    messages=[
        {"role": "user", "content": "Who built you, and what version are you?"}
    ],
)

print(message.content)
```

The name in the prompt should be that of the model actually in use. If the club later moves to a different Claude model, the developer changes the name in the prompt along with the `model` value.